**Which account and how much history? Resuming chats on Claude Sonnet 5.6**

Which account should resend a saved chat to Claude Sonnet 5.6? For Messages API code leaving Claude Haiku 4.5, Claude Sonnet 4, 4.5, 4.6, or 5, use the same account that originally produced the stored conversation. How much should a request carry if the model changes partway through? All of it: send the full history, whichever Sonnet or Haiku model you started from.